A fixed five-minute sleep is the home-made cure for every server error in a ferry operator's connector to Anthropic's Compliance API. It is slow on brief hiccups and repeats errors that waiting may not clear.

The fitting pattern is exponential backoff: start at 1 second and double up to 60 seconds. It applies to a 500 without the `x-should-retry: false` header and to 502, 503, 504 and 529 responses. These 503s are exceptions:

- A small set of local session 503s, which depend on an organization's settings or encryption key rather than on load.
- One with `error.details.error_code` of `deletion_not_run` that carries `x-should-retry: false`.
- One with the code `organization_data_location_unknown`.
- A Security posture 503, which can keep recurring for one organization.

A 500 with `x-should-retry: false` is deterministic and shouldn't be retried.